**Can one GitLab project have a Claude job that reviews code and a separate one that refactors, or am I stuck with a single prompt?**

Separate prompts per job are supported. With Claude Code for GitLab CI/CD (beta), the custom prompt you pass through `-p` holds task-specific instructions, and each job can have its own, for example for review, implement or refactor work. Showing only the relevant lines:

```yaml
claude-review:
  stage: ai
  script:
    - claude -p "Review this MR"

claude-refactor:
  stage: ai
  script:
    - claude -p "Refactor the code as requested"
```

Rules that apply across all tasks, such as coding standards and project conventions, go in `CLAUDE.md`, which Claude reads during runs.